A paralegal has an hour to check citations in a draft analysis of a proposed contractor engagement, and the draft was produced with no legal research connector returning results. She needs to decide where to begin.

Anthropic's claude-for-legal repository answers this in the worker-classification skill of the employment-legal plugin. For cases where cites come from training knowledge, the skill's example reviewer note names the pinpoint citations with the highest fabrication risk in classification analyses and says to spot-check them first:

- ABC-test codifications (the ABC test is one kind of worker-classification test)
- state carve-out subsections, for example CA Lab. Code §§ 2775/2776/2783
- element counts in B2B (business-to-business) exemptions
- purpose-specific test selection, meaning which test governs which legal purpose

This warning goes in the **Sources:** line of the reviewer note, and the individual citations carry the tag `[model knowledge — verify]`.